**Up to 30 days of retention in code execution containers**

Data in Claude's code execution containers can be kept for as long as 30 days. One Messages API tool feature is built on those containers and has the same limit, and it is marked "No" for HIPAA readiness and "No" for both forms of zero data retention, Legacy and Enterprise Frontier Safeguards (beta). That feature is programmatic tool calling, which requests to `/v1/messages` use through the `code_execution` tool.